**Is there a way to check that our KMS key actually works with Anthropic before we rely on it?**

*We registered an external key for our organization and I'd like some proof that the setup is right.*

Yes. The Claude API's beta organization API includes a Validate External Key endpoint for this purpose. An external key config points Anthropic at a key held in your own KMS (key management service), and the endpoint validates that config against your KMS. An administrator calls it with the External Key's ID, Anthropic tries an encrypt/decrypt roundtrip with the configured key, and the response reports `success` or `failure`. When it reports `failure`, the response also carries an error message. The call is `POST /v1/organizations/external_keys/{external_key_id}/validate`.